**Should the column header say "Verified"?**

A music label's release tracker lists contracts and spreadsheets uploaded to Claude Enterprise chats. The designer drew one slot per file for its Microsoft classification, under the heading "Verified".

Both choices overstate what the Compliance API returns. Its `purview_sensitivity_labels` field, in beta for Claude Enterprise organizations, reports Microsoft Purview sensitivity labels. When `type` is `found`, the `labels` array lists up to 16 labels that Anthropic found. The list can be empty, and it can be incomplete, so the slot has to handle zero, one or many entries.

The values are read from the file itself. Anyone who can edit the file can change or remove them before upload. A heading such as "Labels found in file at upload" describes the data accurately.